**`-days 1825`: validity of a "Your own CA" authority**

`-days 1825` is the OpenSSL argument that sets the lifetime of the certificate authority (CA) that you create for the "Your own CA" option of a Claude Enterprise MCP tunnel. The value equals 5 years. Don't plan to use the whole period: the CA has to be replaced more than 90 days before it expires. Under this option you create the CA yourself, and the tunnel stack's setup component reads it from `data/own-ca` on Docker Compose.